For a weekend hackathon, an organizer's script gave Claude a set of judging tools in each team's Slack channel, but it saved only one identifier, the one that starts with `capp_`. On Monday the teardown step has too little to work with.

The `capp_` value names the Claude Tag Bundle, the set of access itself. A detach request in the Claude Tag API (beta, Claude Enterprise organizations only) needs a second value too: the `btgt_` ID of the Bundle target, which is one attachment of the Bundle to a channel or workspace. Looking up where the Bundle is attached supplies that ID. The same lookup shows other attachments, such as one on the workspace, through which Claude would keep the access. In the Python SDK, the target's ID goes first:

```python
client = anthropic.Anthropic()

client.beta.organization.claude_tag.bundles.targets.delete(
    "btgt_011CZkZpBv9yQd6wKhAr8MnU1CZkZwPd5fSj8tMxUr3ZcH",
    bundle_id="capp_011CZkZjLP1cWxj5EtMmdgbq",
)
```